**Computer use: a two-item caching checklist**

Computer use calls for two checks when it is combined with prompt caching on the Claude API. The first concerns images: screenshot presence affects the messages cache, the level that follows tools and system in the cached prefix. The second concerns where the breakpoint marker goes. This field belongs on the computer use toolset entry itself:

```json
"cache_control": { "type": "ephemeral" }
```

Putting it inside a member's `configs` entry does not work, because the API does not accept it there.